**Keeping repeated harness nudges from piling up**

An agent harness, the application code that drives Claude's tool loop, may remind the model after every batch of tool results that "the user hasn't heard from you in a while." The goal is for the model to see just the latest reminder while the message history stays intact, with no old entries removed. The Claude Messages API meets this need with a system message that is rendered for a single turn and is free from then on, called a turn-scoped system message.